**Q: My test-runner subagent definition has a `model` set. When I use it as a teammate in a Claude Code agent team, is that respected, or do I have to repeat the model each time?**

You don't have to repeat it. When a teammate is spawned from a subagent definition and your spawn prompt doesn't name a model, Claude Code uses the definition's `model`. This works in both display modes: in-process, where you reach teammates through the agent panel, and split-pane, where each teammate has its own pane. The condition is that the prompt leaves the model unnamed, as in "Spawn a teammate using the test-runner agent type." Agent teams are experimental and stay off until you set `CLAUDE_CODE_EXPERIMENTAL_AGENT_TEAMS=1`.